**`max_list_cost`: values that return 400**

`max_list_cost` is the cap in a Claude Managed Agents (beta) budget. A request returns a 400 error when `amount` is not a whole number of cents (such as `"25.00"`), when it is zero or negative, or when `currency` is not `USD`. A cap at or below the list cost the session has already consumed is rejected too. This Python update sets $5 and passes if consumed cost is lower:

```python
updated_session = client.beta.sessions.update(
    session.id,
    budget={
        "type": "limit",
        "max_list_cost": {"amount": "500", "currency": "USD"},
    },
)
```